A user looking for recently arrived senior finance staff at a particular company can phrase the search as an ordinary question in Claude and see the results directly in the chat. The Claude marketplace listing that makes this claim belongs to Clay, and it suggests asking things like "Find VP-level finance leaders at Okta who joined in the last 6 months," after which Clay supplies the answer in the conversation.